"No access," "Can view," and "Can manage" are the three levels available for admin permission areas on the Permissions tab of a Claude Enterprise custom role. "No access" hides the area from the member's organization settings. "Can view" is read-only, with Analytics as the exception. "Can manage" gives full read and write access and includes everything that viewing provides. Each level applies to an area as a whole: a role receives all of View or all of Manage, and single pages or settings can't be granted or withheld.